**Q: Claude set a reminder in my task in Claude Desktop on 3P and never asked me first. Does that mean it will also act without my approval when the reminder fires?**

No, the two steps are handled differently. In Claude Desktop on third-party (3P), where reminders in Claude tab tasks are available in version 20.12914.0 or later, Claude sets a reminder without asking the user, so the missing prompt is expected.

The work that follows the reminder runs in the task's permission mode. When a step in that work raises an approval prompt, the prompt waits for you. If the reminder arrives while you are away, Claude goes on working in the same task under the mode the task has, and the prompts it reaches wait for your answer.